# Design note: which issue mentions Claude Code leaves as plain text

Claude Code can turn an issue mention in Claude's reply into a link during an interactive session, given a terminal with hyperlink support. The match is narrow: a link is produced only for the two-part `owner/repo#123` form. Four kinds of mention are left as they were written. Two are excluded by their shape and two by their surroundings.

## Excluded by shape

A **bare number** such as `#123` has no path parts before the `#`. It isn't the two-part form, so Claude Code doesn't link it.

A **nested GitLab path** such as `group/subgroup/project#123` has one part too many. It also falls outside the two-part form and remains unlinked.

## Excluded by surroundings

A reference **inside a code span or code block** is never linked. Its shape doesn't matter here, and a perfectly formed `owner/repo#123` in code formatting is still plain text.

A reference **in a very long reply** is also left alone. The threshold is roughly 1,000 lines or 100,000 characters, and every issue reference in a reply beyond that length stays plain.

## The rules applied

| What Claude wrote | Where it appears | Eligible for a link? |
| :- | :- | :- |
| acme/api#42 | Prose in a short reply | Yes |
| #42 | Prose in a short reply | No, bare number |
| acme/tools/api#42 | Prose in a short reply | No, nested path |
| acme/api#42 | A commit message shown in a code block | No, inside code |
| acme/api#42 | Prose in a 1,500-line reply | No, reply too long |